A shutdown script for a solar-monitoring company's alert agent treats anything other than `paused` as a failure, and it fails every time, although the request succeeds. The developer prints the response body to find out why.

The pause endpoint of a self-hosted Claude Managed Agents server returns the agent with a `status` object, shortened here:

```json
{
  "id": "agent_local_011CYm1BLqPXpQRk5khsSXrs",
  "type": "agent",
  "status": {
    "type": "pausing",
    "paused_reason": {
      "type": "manual",
      "paused_by": { "type": "api_actor", "api_key_id": "server" },
      "paused_at": "2026-11-30T19:47:31.371070Z"
    }
  }
}
```

The `pausing` value means the pause is under way. `status.type` becomes `paused` later, usually within 30 seconds, so the script should accept `pausing` and then retrieve the agent repeatedly until the value changes. The `paused_reason` object records the kind of pause, who set it (`paused_by`), and when (`paused_at`), which the script can write to its log.